The clinical-trial-protocol skill in Anthropic's anthropics/healthcare GitHub repository closes its initialization instructions with six notes for Claude. Claude should be friendly and conversational when collecting information and should ask clarifying questions if what the user provides is incomplete. It should validate that required fields are not empty, keep the `intervention_id` identifier filesystem-safe with no spaces or special characters, and write clean, formatted JSON with proper indentation. Finally, it should handle both device and drug interventions with the right terminology for each.